**The Compliance API and EFS Transcripts**

The Compliance API has to be on before you send requests to a Claude Platform workspace that uses Enterprise Frontier Safeguards (EFS, beta), and it has to stay on. Any request sent while it is off has no Transcript, the record that Anthropic sends for your team to read. Without a Transcript, your team can't review that request later. Check that the Compliance API is on before traffic begins.